**Our threat model for self-hosted Claude Managed Agents treats attached repos as passive data. Fair assumption?**

No. On a self-hosted Claude Managed Agents server, an agent can follow skills that it finds in the `.claude/skills` directory of its session's repositories. Whoever can commit to that directory can therefore give the agent instructions, so list those committers in your threat model.

The related switch is `git.repository_skills` (`CMA_GIT__REPOSITORY_SKILLS`), which defaults to `true`. It controls only whether the server tells the agent to look for skills there. Turning it to `false` removes that prompt but isn't a complete block: an agent that lists the repository's files can still come across a skill and follow it.